**Cowork asks for approval constantly. Any way to cut that down with the HIPAA configuration applied?**

There is one option. Cowork has two modes that let Claude act with fewer approvals from you, and the HIPAA configuration on a Claude Enterprise organization treats them differently. "Automatically approve" mode is covered under Anthropic's Business Associate Agreement (BAA), so it can be used with protected health information (PHI) in Cowork (local mode), meaning Cowork in Claude Desktop. It is off until an Owner turns it on in Organization settings > Capabilities. "Skip all approvals" mode is not available while the configuration is applied, and no setting enables it. Your route is to ask an Owner about "Automatically approve."